Two engineers at a freight company disagree about how to test their Claude-based shipping-quote bot. One wants to bring in a new testing framework. The other notes that the repository already has a `scripts/` directory full of Click command-line tools that everyone knows how to run.

The second engineer has the better fit. An eval runner for a Claude app is the code that loads test inputs, runs the app on each one and grades the outputs, and it works best when it stays simple and follows the codebase's existing idiom. With a `scripts/` directory of Click CLIs, the runner becomes one more Click CLI. In a repository where everything is pytest, it becomes a pytest. The exact shape counts for much less than whether the team trusts the chosen inputs and the grades.